**Porting note: one refusal check for Claude on several platforms**

A company serves its product through Amazon Bedrock in one deployment and Microsoft Foundry in another, and wants to know whether refusal responses exist in both. They do. Support is stable on the Claude API, Amazon Bedrock (bedrock-runtime included), Claude Platform on AWS, Microsoft Foundry, and both the Anthropic managed and Google managed forms of Claude Models on Google Cloud.

Confirm the model next. Supported models by family:

- Fable: `claude-fable-5-2`, `claude-fable-5-1`, `claude-fable-5`
- Mythos: `claude-mythos-5-2`, `claude-mythos-5-1`, `claude-mythos-5`
- Opus: `claude-opus-5-6`, `claude-opus-5-5`, `claude-opus-5`
- Sonnet: `claude-sonnet-5-6`, `claude-sonnet-5-5`
- Haiku: `claude-haiku-5-5`

The shared check is a 200 status with `stop_reason: "refusal"`. A test on `content` is the wrong signal, and so is a test on the `category` or `explanation` fields of `stop_details`, the object that describes the refusal. Both fields stay `null` for good when no named category fits.

That check identifies one of four kinds of decline, the refusal by a safety classifier. It is also the only kind that triggers fallback, meaning a retry on another model. The remaining three trigger none. Claude declining in its own words arrives as a 200 with ordinary text. A rejection by input or copyright validation is a 400 error. A rate limit, overload, or server error arrives as a 429, 529, or 500 error. Even for a classifier's refusal, server-side fallback doesn't retry when the category is an excluded one.